**Isn't server-side context editing something to just leave on for every Claude agent?** *I assumed that fewer tokens in context always means a smaller bill.*

That assumption misses the cache. Context editing and compaction, both run server-side on the Claude API, target one workload shape: a long agent loop in which bulky results pile up over many turns. Every edit breaks the prompt cache from the edited point onward, so the tokens removed have to be worth more than the cache reads lost.

Skip both features in two cases. A short loop doesn't accumulate enough to justify them, and a loop that still needs the content being cleared would lose material that it depends on. For a long loop full of results that are no longer needed, try one of them and measure cost per task alongside pass rate.